# Questions administrators ask about restricting models in Claude Code

**Does setting `model` lock users to that model?**
No. It selects the model that is active at session start and enforces nothing afterward. Users can open `/model` and choose Default, which resolves to the system's runtime default regardless of `model`. That changes only when `enforceAvailableModels`, or the version-blocking keys `deniedModels` and `availableModelsMatch`, apply to Default.

**What does an empty allowlist do?**
With `availableModels: []`, no model can be selected by name. `enforceAvailableModels`, the setting that extends the allowlist to Default, has no effect in that configuration.

**What happens when someone asks for a blocked version?**
A model is blocked when `deniedModels` names it or when an allowlist with `availableModelsMatch` set to `"exact"` leaves it out; both are managed settings that need Claude Code v2.1.283 or later. The picker hides the model, and typing `/model <name>` is rejected. At startup, a blocked model ID given through `--model`, `ANTHROPIC_MODEL` or the `model` setting is replaced by the Default option.

**Do hooks fail if they name a denied model?**
The request runs on the session's model instead. This covers hooks and background requests naming a model that `deniedModels` blocks, such as the `model` field of an agent hook.

**How are Amazon Bedrock Mantle model IDs handled?**
Any `availableModels` entry beginning with `anthropic.` becomes a custom option in the `/model` picker. If the Mantle endpoint is enabled, entries that match the Mantle format are sent to it. The picker still shows only listed entries. A Mantle ID contains a family name, so it turns off that family's wildcard entry; add the version prefixes or full IDs that users should keep.